A private tutor is planning sessions for a client who learned only federal court procedure and will be tested in California. He needs a short list of places where that knowledge will lead her astray.

The `bar-prep-questions` skill in the Law Student plugin of Anthropic's claude-for-legal repository names civil procedure as a common divergence area, meaning a subject where a state's rule can differ from the majority or federal one. The split runs between the Federal Rules of Civil Procedure (FRCP) and state rules. For the California Code of Civil Procedure, the skill cites three points: 170.6 peremptory challenges, demurrers as opposed to 12(b)(6) motions, and a different discovery scope.

The client can drill the subject through `/law-student:bar-prep-questions`. California has a state-specific component and Civ Pro is a divergent subject, so the skill has Claude ask whether the session should use majority rules, state rules or a mix.